Two ratings look nearly identical to a developer writing a subtitle-timing assistant for a film studio, and he is tempted to treat them as one. His studio has legacy zero data retention (Legacy ZDR) on the Claude API.

In Anthropic's feature eligibility tables they mean different things. "Yes" says the feature is fully eligible under the arrangement. "Yes (qualified)" says prompts and Claude's outputs aren't stored, but a bounded technical artifact is retained briefly so that the feature can function; the row's Details column names it.

A plain "Yes" has one condition under Legacy ZDR. For a Covered Model, it applies only if the organization qualifies to use that model under Legacy ZDR. Covered Models otherwise require 30-day retention, and they are Claude Opus 5.6, Claude Fable 5.2, 5.1 and 5, and Claude Mythos 5.2, 5.1 and 5. He should check his model as well as the row.